**A tool list that differs from one turn to the next**

A trip-planning assistant might offer a flight lookup tool early in a conversation and swap it for a hotel tool later. Keeping the prompt cache intact across that swap became possible in beta on July 24, 2026, for Claude Opus 5, Claude Opus 4.8, Claude Fable 5 and Claude Mythos 5. Tools could be added or removed between turns once requests carried the `mid-conversation-tool-changes-2026-07-01` beta header, which enables mid-conversation tool changes.